A veterinary group that used the earlier Claude in Slack app moved a few clinic channels to the new version, and Claude answers there. Yet when three practice managers add Claude to their shared direct message, it never responds. Samir, the administrator, is asked why.

Group DMs, which are Slack direct messages among several people, depend on the workspace's version. Claude Tag doesn't respond in them where the workspace's **Claude Tag version** is still **Legacy (disabled)**. That value may be set on the workspace's own page or inherited from the organization's **Slack** page, so it can apply even though Samir never chose it for this workspace.

To have Claude answer, he opens the workspace's page under **Claude's access > Channels** (`https://claude.ai/admin-settings/claude-tag?access=channels`), selects its **Advanced** tab, and sets **Claude Tag version** to **New**.